**sec-default and policies no administrator composed**

The sec-default mod in Claude Code does not take `allowModsToOverrideDenyRules`, its option for letting a person's plugins override deny rules, from a policy that no administrator composed. Two cases are named. In one, the only policy is a document the person can write themselves, the Windows `HKCU` hive. In the other, it is a remote policy that the server has not yet confirmed this session. Such a policy still holds what it holds, but it grants nothing.